**What the network team needs to open**

Several researchers in a university lab can't reach their workstation coding sessions from a browser. They all see "Remote credentials fetch failed", and Lena, the network administrator, wants to know whether her firewall is involved.

It may well be. Remote Control, the Claude Code feature that connects a local session to claude.ai/code or the Claude mobile app, requires access to the Anthropic API on port 443. A firewall or proxy that blocks the outbound HTTPS request is a common cause of this message.

One clue changes the diagnosis. If `Session creation failed — see debug log` appears too, the failure came earlier in setup. To find that error, start a session with a debug log:

```bash
claude --remote-control --debug-file claude-debug.log
```

Searching the log for `code-session` turns up the error in both cases.